**Shrinking yesterday's tool output**

Replacing a bulky old tool result with a shorter one saves context, but on Claude Haiku 5.5 and other preserved thinking models it changes a message that later reasoning was bound to. This "micro-compaction" sits beside windowing, keeping only the last N turns, client-written summaries, reordering, media limits and the trimming done after a context-length error. All of it is history management in a Claude API harness. For summaries, note whether original turns follow verbatim, as the choice of fix depends on the answer.